A monthly count is the only traffic record for a city tree-planting hotline's Claude API chatbot. There are no timestamps and no token logs, and its maintainer needs a rough idea of whether prompt caching would hit.

With aggregate volume alone, treat requests as Poisson arrivals. The hit rate is then approximately `1 - e^(-lambda·TTL)`, where lambda is requests per second and TTL is the lifetime of a cache entry. In Python:

```python
import math

def poisson_hit_rate(requests, period_seconds, ttl_seconds):
    lam = requests / period_seconds  # requests per second
    return 1 - math.exp(-lam * ttl_seconds)
```

When lambda times TTL equals 1, the formula gives about 63%, and at 3 it gives about 95%. The result is an approximation, though a better one than comparing the average gap with the TTL. If the app begins logging timestamps, simulating hits over the real gaps becomes possible.